Ten minutes before a phone call with a prospect, Tomás, who manages a small sales team at a catering company, cannot remember where the deal stands. Later that day he also has to review how his representatives are performing.

The Nutshell CRM listing on the Claude marketplace names both situations as uses. CRM stands for customer relationship management, the system that holds a company's sales records. According to the listing, a user who connects a Nutshell account to Claude can ask questions about the pipeline of deals in progress, look up contacts, track leads and surface sales insights. The listing gives three examples: prepping for a call, checking deal status and reviewing team performance.

After connecting his Nutshell account through the listing's "Add to Claude" button, Tomás could type a question about the prospect's contact details or the deal's status directly in Claude.